**Acceptance criteria: an eval runner fit for hill-climbing**

*User story.* As a developer improving a Claude-powered app with `/claude-api hillclimb`, which repeats a cycle of one change followed by a full run of a fixed eval, I need a runner whose output and behavior the loop can trust. Below, `vN/` is the folder for round N, and a rep is one repetition of a case.

**1. Scope is visible before spending.**
Given an approved plan, when a pass is about to start, the runner prints what it resolved:

```
case count × reps × model × estimated cost
```

Given a plan for 80 cases, when the dry run resolves 64, the pass stops. Logging a warning and carrying on fails this criterion.

**2. Throughput is high and retries are polite.**
Concurrency goes as high as the rate limit allows, because pass duration sets the cadence of the loop. This holds only when retries back off with jitter. A runner with a hot retry loop fails, since on shared quota another party's burst would show up as zero scores.

**3. Outputs land in the round folder.**
After a pass, the finished folder contains:

```
vN/
  change.patch              diff for this round
  skill.md                  full post-change artifact (example name)
  results.jsonl             per-case results
  summary.json              aggregate
  traces/<id>_rep<k>.json   one transcript per case and rep
```

The patch and the artifact snapshot are saved when the change is applied; the pass adds the results, the summary and the traces.

**4. The trajectory file is untouched.**
The runner does not write `trajectory/scores.tsv`. Whichever report builder is in use, full or lite, regenerates it from the round files.